**Specifying the output shape: the main control on reply length**

Specifying the output shape with an example is the primary Claude API lever when long visible responses drive cost: the prompt shows what a finished answer should look like. Two supports go with it. `max_tokens` serves as a backstop rather than the main means of shortening replies. A stop-sequence sentinel, a marker string that ends generation when it appears, gives the model a way to exit early.